# Recipe: a PHP function that converts an inbox message into a contact array

**Problem.** Demo requests arrive as free-form email, and the application needs the same four fields from each one.

**Ingredients.** The Claude PHP SDK, the model `claude-opus-5-6`, and structured outputs, the Claude API feature that makes a response conform to a JSON schema. The schema below declares three strings and one boolean, marks all four as required, and forbids extra properties, so the returned JSON has exactly those four keys.

```php
use Anthropic\Messages\OutputConfig;
use Anthropic\Messages\JSONOutputFormat;

function extractContact($client, string $email): array
{
    $message = $client->messages->create(
        maxTokens: 1024,
        messages: [
            ['role' => 'user', 'content' => 'Extract the key information from this email: ' . $email],
        ],
        model: 'claude-opus-5-6',
        outputConfig: OutputConfig::with(format: JSONOutputFormat::with(schema: [
            'type' => 'object',
            'properties' => [
                'name' => ['type' => 'string'],
                'email' => ['type' => 'string'],
                'plan_interest' => ['type' => 'string'],
                'demo_requested' => ['type' => 'boolean'],
            ],
            'required' => ['name', 'email', 'plan_interest', 'demo_requested'],
            'additionalProperties' => false,
        ])),
    );

    $textBlock = array_find($message->content, static fn ($block): bool => $block instanceof \Anthropic\Messages\TextBlock)
        ?? throw new \RuntimeException('Expected a text block in the response.');

    return json_decode($textBlock->text, associative: true);
}
```

**Discussion.** The `$client` argument is created with `new Client()`. In the call, `maxTokens:` and `outputConfig:` are the camelCase PHP names for `max_tokens` and `output_config`, while the message is a simple array with `role` and `content` keys.

Claude's answer arrives as a JSON string in the `text` property of a `TextBlock`, one of the entries in `$message->content`. The `array_find()` callback picks that block by class. If nothing matches, the `?? throw` clause raises an exception before any decoding is attempted.

With `associative: true`, `json_decode()` returns an array whose values keep their JSON types. For an email from John Smith about the Enterprise plan and a Tuesday demo, `plan_interest` is the string "Enterprise" and `demo_requested` is the boolean `true`.